Shoppers at a wine store's tablet kiosk walk away before the pairing suggestion appears. The contractor who inherited the kiosk code has no theory about the cause and doesn't know what to ask for.

Typing `/claude-api latency-optimize` with nothing after it is enough. The subcommand doesn't open with questions. It reads the code that calls the Claude API and any timing logs, works out what shoppers wait for and where the time goes, and returns with two or three changes that fit, what each risks and what measuring them would take.

Those changes are described and not yet made, because a bare subcommand is not a request to edit. Timing them spends real API money, so the reply ends with the expected cost and asks for approval. If the repository has no code that calls the Claude API, it says so and asks which code is meant.